Two colleagues building a crossword generator keep talking past each other. One wants to feed Claude partial grids while a slow solver runs. The other wants to know why Claude's remarks before a tool call never appear on screen. Each says the answer is under "progress updates".

Both are right, because the Claude Platform documentation uses the term for two things. With async tools, a progress update comes from the application: it is a late `tool_result` with `"status": "running"` that carries interim output to Claude. That meaning fits the partial grids.

Where the documentation lists the models and `thinking.display` settings for text written before tool calls, a progress update comes from Claude: it is Claude's own note. That meaning fits the missing remarks, since on some models such text can arrive as a `thinking` block that is empty at the default `thinking.display`.